Whether simulated personas can stay consistent enough to train models on long-horizon tasks is the question Tejas Prabhune is working out at the post-training company he is building. A hackathon project also serves as a test for that company. He made it with Tanmayi Priya Dasari, a fellow UC Berkeley electrical engineering and computer science major whom he met through the campus Machine Learning club. Their project, entered in the June 2026 Claude Opus 4.8 Build Day hackathon, is Sim Francisco.